For a quarterly headcount report, a data analyst needs every Zoom user on the account in one list, however many batches that takes. The Zoom plugin's GraphQL reference shows a JavaScript loop for the beta Zoom GraphQL API, `fetchAllUsers`, that does this. It relies on `graphqlQuery`, the reference's helper that POSTs a query and variables to `https://api.zoom.us/graphql` and returns the `data`.

```javascript
async function fetchAllUsers() {
  let allUsers = [];
  let cursor = null;
  let hasNextPage = true;
  
  while (hasNextPage) {
    const result = await graphqlQuery(
      `query($cursor: String) {
        users(first: 100, after: $cursor) {
          edges {
            node { id email firstName lastName }
          }
          pageInfo {
            hasNextPage
            endCursor
          }
        }
      }`,
      { cursor }
    );
    
    allUsers.push(...result.users.edges.map(e => e.node));
    hasNextPage = result.users.pageInfo.hasNextPage;
    cursor = result.users.pageInfo.endCursor;
  }
  
  return allUsers;
}
```

The cursor starts as `null` and `hasNextPage` as `true`. Each pass collects up to 100 users, takes both values from `pageInfo`, and the loop ends once `hasNextPage` is false.